**Q: I just created my first Claude Code project and Claude started doing things before I typed a word. Is that normal, and does it count against my plan?**

Yes to both. On your first Claude Code project (public beta), Claude takes a turn by itself right after creation unless you send a message first, and that turn uses your plan. If the project has a repository it can read, Claude may start one thread, a worker session, to explore it and propose next steps. Claude may also post **Setup recommendations** listing repositories to add and scheduled tasks to create. Every recommended item is on by default, so switch off the ones you don't want before clicking **Update setup**. You can also ignore the recommendations and describe work yourself.